The troubleshooting wiki at an auction house's cataloging team has a blunt tip: when Terraform gets stuck on something, drop it from state and move on. A new hire is about to follow it after seeing `Cannot tell whether the resource exists`.

That tip is wrong for this error. The team uses the Anthropic Terraform provider with `platform = "bedrock"` for Claude Managed Agents on Amazon Bedrock. There, the message stops a read or delete when the AWS account lacks Claude Managed Agents in the configured region, or when the Bedrock project does not exist. The resource stays in state.

The recovery order is:

1. Check `aws_region` in the provider block.
2. Check `workspace_id`, which should be `default` or the `proj_` ID of an existing project.
3. Run the same command again.

`terraform state rm` is appropriate only if the resource is gone.